The verification checklist in `calculation-standards.md` (pitch-deck skill, Pitch Agent plugin, Anthropic's anthropics/financial-services repository) is to be run before any calculated value from source data is used. It has four parts: formula, input, output and consensus verification. Formula checks confirm the compound annual growth rate formula `PV × (1 + r)^n`, multiples as enterprise value ÷ metric, the correct base year in growth-rate denominators, and percentage shares summing to about 100% where applicable. Input checks confirm that base-year figures match source documents, growth rates match the stated methodology, the time period n is correct, and currency and units ($bn vs $m) are consistent.